**Why is `email_address` always null on our flagged messages?** And some actors have no email field at all. We're on Claude Platform.

In the Safety Cases API (beta, part of the Compliance API), `email_address` is always `null` for an organization with no parent organization, and it can be `null` in other organizations too. The field belongs to only one of the sender types on Claude Platform:

| Sent with | `actor` type | Fields |
| --- | --- | --- |
| A personal key or a user's sign-in | `user_actor` | `user_id`, `email_address` |
| A workspace key | `api_actor` | `api_key_id` |
| A service account | `service_account_actor` | `service_account_id` |

A `user_actor` identifies the account, not the person who wrote the prompt, so use your own logs to find the author. Anthropic can add other `actor` types, so accept unknown ones.